**Claude Desktop on third-party (3P)**

Claude Desktop on third-party, abbreviated 3P, is the setup in which Claude runs through a provider that the organization chooses. Amazon Bedrock is the example Anthropic gives. In its December 12, 2026 changelog, Anthropic listed several admin controls specific to this setup, covering the "Always allow" option, the Microsoft 365 firewall allowlist, managed connector headers and live artifacts.